**Authenticating with GCP before calling Claude through Vertex AI**

Access to Claude models on Vertex AI requires authenticating with Google Cloud Platform (GCP) first. One of the test questions in the Claude Cookbook's retrieval augmented generation (RAG) guide, published July 2, 2024, covered this prerequisite, and its answer was a single command to run beforehand:

```
gcloud auth application-default login
```

The order matters: you complete the login, and only then do you access the Claude models.